**Q: MCP server or custom tool? I keep mixing them up in Claude Managed Agents. My agent should post to Slack.**

Slack is a third-party service, so use an MCP server, as you would for GitHub or Linear. Each MCP server you add implies a credential that has to be ready at session kickoff. Linear MCP, for example, needs a Linear API token. Note the requirement while designing the agent, then store the credential in a vault at session setup with `vaults.credentials.create()`.

A custom tool solves a different problem: it is only for calls that your own application must answer. You declare a name, a description and an input schema, and your own handler code produces the response. If your app doesn't need to be the one replying, a custom tool is the wrong fit.